Trusted organizations is a list in Claude Managed Agents (beta) for cases where sandbox code has to use another organization's credentials and the call cannot be moved. Once an organization is added, its access tokens and API keys work in your sandboxes like those of the organization running the session. Two groups of calls must still be moved: those that fail with a key from any organization, and those that trigger a Claude Code routine in another organization. A routine token from a trusted organization continues to count as another organization's key.